`Messages.CountTokens` and `Beta.Messages.CountTokens` began working on Amazon Bedrock clients in version 2.23.0 of the Anthropic Go SDK, released on 2026-12-16. The client must be built with `bedrock.WithConfig` or `bedrock.WithLoadDefaultConfig`, and both methods call Amazon Bedrock's CountTokens API. AWS asks for two IAM permissions, `bedrock:CountTokens` and `bedrock:InvokeModel`. These requests omit the user profile ID. Bedrock supports counting for only some models, addressed by foundation model ID.